**Q: We moved Claude for Outlook to management from the Enterprise Admin Console, so no Microsoft Graph tokens sit in local storage anymore, right?**

Not entirely. While a member is signed in to Claude for Outlook with an organization that manages the add-in from the Enterprise Admin Console, Microsoft's sign-in library keeps new tokens for its Microsoft Graph calls only in memory. Two exceptions remain.

First, the library still saves the tokens from an Amazon Bedrock sign-in in local storage, and those include a Microsoft Graph access token with the `User.Read` permission. Second, the library does not remove tokens that it saved in local storage earlier, so tokens from before the move to console management can still be on the device.